Noor runs training at a logistics company and is packaging onboarding help for new hires. Some will use Claude Code, some Cowork, and most only chat on claude.ai. She wants one package that works for all of them.

A Claude plugin fits: it is a folder that bundles skills, MCP connectors, commands, and agents so people add them together. Not every Claude app loads every component, though, so Noor should design for the narrowest app her audience uses, which here is chat.

Skills and commands are the safe core because they load in chat, Cowork, and Claude Code. One difference matters. In Cowork and Claude Code, a person runs a command by typing its name, such as `/expense-reports:summarize`. In chat, that command loads as a skill, and Claude applies it when the task fits.